A library catalog assistant runs a long duplicate scan in the background, plus quick lookups that return in a second. When the scan finishes, the developer wants to mark it as over. He also wonders whether every quick lookup now needs a label.

With async tools on the Messages API (Claude Opus 4.8 and newer), a slow call is first answered by a `tool_result` with `status: "running"` and gets its outcome in a later block. Setting `status: "completed"` on that later block says that the call has ended. A block that carries neither `status` nor `is_error` means exactly the same thing.

The quick lookups therefore need no change: their plain results already count as ended calls. For the scan, he sends the duplicates in a second `tool_result` for the same call, with `completed` or with neither field, and keeps the wait tool (`wait_20261101`) in `tools`.